Marcus leads a data team at an investment firm with two jobs to automate. One is a complex financial analysis; the other is pulling fields out of a large stack of forms. He is unsure whether both need the same AI model.

They do not, according to Anthropic's guide "Building effective AI agents." Choosing a model means balancing three factors: capabilities, speed and cost. For complex financial analysis, or for building multi-agent coding frameworks, the guide advises the most capable model available. For extracting data from forms, or for processing thousands of straightforward customer support tickets, it says a lighter, faster model does the job just as well at a fraction of the cost. The guide likens this to picking from a toolbox: a sledgehammer is wrong for hanging a picture frame, and a tack hammer is wrong for demolishing a wall. Marcus assigns one model tier to each job.